After her team's Claude Code settings were tightened, a front-end developer on Linux finds that every `yarn` command Claude runs stops. Nothing in her project changed.

The README of Claude Code's HIPAA settings example, in the anthropics/claude-code repository, warns of this case. `sandbox.filesystem.denyWrite` lists paths that sandboxed commands may not write. On Linux and WSL2, the sandbox stands in for a listed path that doesn't exist with an unreadable placeholder. If `~/.yarnrc.yml` is on that list but absent from the computer, every `yarn` command stops.

The remedy belongs to the administrator: on Linux and WSL2, create each listed path before deploying the settings. Shell files need more than an empty file, since an empty `~/.bash_profile` or `~/.xinitrc` can break a login. Those files should be given real content.